**Two checks for the colleague who approves during testing**

Say a teammate will click through the approval while a developer tries out charging Claude API requests to a second organization of their own. The teammate must hold either the Admin role or the Billing role in that second organization, the test customer. And because the OAuth app isn't live yet, only listed people can link it, so the teammate's Claude email address has to be added to the app's **Test users** list. Linked billing, in beta, calls this person the test user.